**Q: I'm building a long-running agent in Python and want context management, a way to clear thinking, and file-based memory. Which Anthropic SDK release do I need for each?**

The Anthropic Python SDK added these over three releases:

- **Context management features** arrived in version 0.69.0 on 2025-09-29.
- **The ability to clear thinking in context management** was added in version 0.72.0 on 2025-10-28.
- **Support for filesystem memory tools** came in version 0.86.0 on 2026-03-18.

Clearing thinking was not part of the original context management release. It followed about a month later. Because you want all three, 0.86.0 is the earliest version of the Python SDK that fits your agent.